Two subsidiaries use the same session-summary bot, yet long Claude Code sessions look different between them: after the client condenses its history, one shows the condensed material and the other seems to skip it. The organization's retention setting can explain this.

In Compliance API local session transcripts (Claude Enterprise, sessions on users' machines), a mid-session history rewrite such as context compaction appears as a message with `provenance.type` `synthetic_marker`, a record generated by the endpoint. The new content the client sent follows it.

When the organization has a finite retention period and that new content includes assistant messages, the transcript withholds it up to and including its last assistant message. A second marker notes the withholding. Only the user messages after that point appear, then the rest of the session. The bot should treat both markers as section breaks and not summarize them as dialogue.